**Any Claude user: the option that makes an app linkable**

**Any Claude user** is the option to select for **Who can link** on a Claude Platform OAuth app that uses linked billing (beta). If that setting instead reads "only" after the developer's organization name, nobody can link the app, and its redirect URI receives `error=access_denied` with the `state` value. To fix it, open the app's **Settings** tab, select **Any Claude user** and click **Save changes**.